**Q: Every session I type the same "please watch this log" request into Claude Code. Is there any way to have a watch start by itself?**

Yes, through a plugin. Normally a background watch begins when you ask Claude to start one with the Monitor tool, for instance to tail a log file and flag errors as they appear. A Claude Code plugin can instead declare monitors of its own, known as plugin monitors. Those start automatically when the plugin is active, so you don't have to ask Claude to start them.